The "Claude Code Report" format, as shown in the claude-code-action test fixture `sample-turns-expected-output.md`, has a fixed outline. It begins with a `## Claude Code Report` heading and a `🚀 System Initialization` section that states how many tools were loaded. Each turn follows, with horizontal rules (`---`) between them. A `✅ Final Result` section closes the report with a summary and a line giving cost and duration. With the fixture's sample values, the opening looks like this:

```markdown
## Claude Code Report

## 🚀 System Initialization

**Available Tools:** 8 tools loaded

---
```